**About $16 and 23 minutes for 8 filings**

About $16 at list price and 23 minutes of running time: that is what was recorded for turning 8 SEC filings, 2.8 MB of text in all, into a knowledge wiki on Claude Managed Agents. These figures describe a single run, and anyone repeating it should expect different numbers depending on the model chosen, the corpus and current pricing. The run used the default `core` tier of the knowledge-wiki quickstart, which lives at `managed-agents/knowledge-wiki` in anthropics/claude-quickstarts.